**How long a Claude Code approval lasts**

An approved Bash command stays approved in that repository for good, while approval to edit files is gone once the session ends. Both results come from the same prompt choice in Claude Code, "Yes, and don't ask again". Its scope follows the tool type. For WebFetch the lasting approval is tied to a repository and a domain, and for WebSearch it is tied to the repository alone. Edits and writes are the temporary case, because that approval is never saved to a settings file.